Late on a Thursday, backend developer Aisha has Zoom's notifications arriving at her server but is unsure which fields to read to find a finished recording's files, and what to send back.

The partner-built Zoom plugin for Claude, in Anthropic's knowledge-work-plugins repository, includes a sample webhook handler in its Recording & Transcription guide. The request body carries `event` and `payload`. When `event === 'recording.completed'`, the handler reads `uuid` and `recording_files` from `payload.object`, loops over the files, and replies with `res.status(200).send()`:

```javascript
app.post('/webhook', async (req, res) => {
  const { event, payload } = req.body;
  
  if (event === 'recording.completed') {
    const { uuid, recording_files } = payload.object;
    
    for (const file of recording_files) {
      if (file.file_type === 'MP4') {
        await downloadRecording(file, uuid);
      }
    }
  }
  
  res.status(200).send();
});
```

The 200 reply sits outside the `if` block, so other events receive it as well. `downloadRecording` is the guide's helper that saves an MP4 file to disk.